Priya maintains a secrets manager, and every time the billing key changes she asks an admin to paste it into Claude's Slack setup by hand. The Claude Tag API (beta, Claude Enterprise plans) lets her job do this directly. The key lives in a credential, an entry in a bundle that lets Claude call a service without seeing the secret. With an API key that has the `write:claude_tag` scope, she posts a new `auth` object to the credential's URL:

```bash
curl -X POST \
  "https://api.anthropic.com/v1/organizations/claude_tag/bundles/$BUNDLE_ID/credentials/$CREDENTIAL_ID" \
  -H "content-type: application/json" \
  -H "x-api-key: $ANTHROPIC_API_KEY" \
  -H "anthropic-version: 2026-10-21" \
  -H "anthropic-beta: experimental-claude-tag-2026-10-21" \
  -d @- <<EOF
{
  "auth": {
    "type": "bearer",
    "headers": [
      {"name": "Authorization", "value": "Bearer $NEW_BILLING_API_KEY"}
    ]
  }
}
EOF
```

For a `bearer` credential, the new `headers` list replaces the old one. If the service needs a second header, she must send that one again too. She should also read the credential first, since someone might have changed its hosts or settings.